When an email event occurs in Anthropic's Email Agent Demo, the system runs any matching code it has already loaded, and it loads that code automatically as long as it is enabled. The code sits in TypeScript files under `agent/custom_scripts/listeners/`. An exported `config` object states the event type and metadata, an exported `handler` function does the filtering and processing, and `ListenerContext` methods carry out the actions. These files are called listeners.